A trade journalist covering real estate technology is writing about vendors that added AI writing features. She wants to know whether one of them started from nothing or built on earlier work.

For AppFolio, Anthropic's customer case study gives a timeline from Chief Scientist Christfried Focke. "We've been investing in AI for over five years now, starting with traditional ML," he said, where ML means machine learning. He added: "About three years ago, we started investing in a platform approach to democratize AI across all our product development teams."

Both spans count back from when Focke spoke for the case study. The study presents AppFolio's adoption of Claude in Amazon Bedrock as building on those years of investment, and it says the platform-first strategy proved crucial when generative AI emerged.